At 9:10 AM, an engineer at a crossword publisher raises the spending limit on the daily puzzle-drafting job from $10 to $20. The run that began at 9:00 AM pauses at $10 anyway, and she wonders whether the update was lost.

The update worked. With scheduled deployments in Claude Managed Agents (beta), the deployment's `budget` is copied onto each session at its start. A new value reaches only runs started afterward, and a session already in progress holds on to its original cap. Her Python SDK call, with the amount in cents, governs tomorrow's run onward:

```python
client.beta.deployments.update(
    deployment.id,
    budget={
        "type": "limit",
        "max_list_cost": {"amount": "2000", "currency": "USD"},
    },
)
```

To give this morning's run more room, she changes the cap through the session itself. The deployment run record for 9:00 AM contains the `session_id` that identifies it.